Before your personal Claude account goes into a Team or Enterprise workspace, you get a final screen showing which content will transfer and which will stay behind. Read it carefully, because there is no undo and no option to hand-pick chats. The same rules about content apply to voluntary migrations and to admin domain claims on Enterprise. Your account stays exactly as it is while you review, and the irreversible step begins only when you click "Move now."